Mei's analytics service reads clickstream records and writes summaries, but the first request after a quiet period is slow, and she has no clear view of where time goes. She also needs to attach a new Kafka topic as an input.

The core AWS Lambda skill in the AWS Serverless plugin, available in the Claude plugin marketplace, covers all of this. Its scope is full-lifecycle serverless development: initializing projects, configuring event sources, performance tuning, cold-start mitigation and observability. The event sources it names are DynamoDB, SQS, Kinesis and Kafka, so her new topic is included. For visibility it works with CloudWatch and X-Ray. Mei's slow first request falls under cold-start mitigation, and one example prompt for the plugin fits directly: "Help me debug cold starts in my Lambda function".